Two situations do not call for a Claude Code self-hosted environment, the Team and Enterprise public beta that moves cloud sessions onto an organization's infrastructure. In the first, every developer runs Claude Code only on their own machine, so no self-hosting setup is needed. In the second, someone keeps a machine of their own always on, wants Claude Code running there, and wants to steer it from other devices. That second need is met by Remote Control, which Pro, Max, and Ultra plans also include.